**Q: After my Compliance API Activity Feed poller saves a fresh Security posture attestation, should the following run save it too? It's still inside the time window I query.**

It should read the activity again but not save it again, and checking this is the second half of testing the integration. Run the loop once more after the new `org_security_control_attestation_updated` activity has been stored, and confirm that no second copy appears in your SIEM.

Every run re-reads a fixed 4-hour look-back window, so consecutive runs overlap and return the same activity. Deduplicating on `id` is therefore required:

```text
for activity in page.data:
  if activity.id is not in stored_ids:
    store(activity)
    add activity.id to stored_ids
```

A duplicate after the extra run means this check needs fixing.